Tomás leads a four-person security team and would like AI help with the alert backlog, but he doesn't know how to begin without betting everything on an untested setup. Anthropic's post "Preparing your security program for AI-accelerated offense" suggests a small first step. Pick one noisy rule with a known-high false positive rate. Wire a frontier model into that rule's alert stream with read-only access to the underlying data, and have it produce a structured disposition for every firing. Then measure its agreement against a human reviewer for two weeks. If the agreement rate is tolerable, the team expands to the next rule. The post says it isn't worth trying to automate the whole queue at once, so Tomás would grow the setup one rule at a time.